Reading a plugin inventory and publishing a plugin call for different scopes on an Enterprise Admin API key, even though the URL is identical. In a Claude Enterprise organization, a reporting script that only looks at plugins uses `read:plugins` and sends `GET /v1/organizations/plugins`. A build job that adds a plugin owned by the organization uses `write:plugins` and sends `POST /v1/organizations/plugins`. These two requests are the list and create operations of the Plugins API.